Cache read pricing in Claude prompt caching differs by model, so no single figure covers them all. A read is input served from an existing cache entry, priced as a multiple of base input price.

| Models | Multiplier | Price |
|---|---|---|
| Claude Fable 5.2, Claude Mythos 5.2 | 0.025× | $0.20/MTok |
| Claude Fable 5.1, Claude Mythos 5.1 | 0.025× | $0.25/MTok |
| Claude Opus 5.6, Claude Opus 5.5 | 0.05× | $0.20/MTok |
| Claude Sonnet 5.6, Claude Sonnet 5.5 | 0.05× | $0.10/MTok |
| Other models | about 0.1× | varies |